The following message is one of the 403 `permission_error` bodies returned by the Claude Compliance API's project delete for a project in the new projects experience:

```text
The project's organization has compliance settings under which only an API key created in that organization can delete this kind of project. Nothing was deleted.
```

It reports a block from the organization's compliance settings, and missing scopes on the key play no part. A client should not match on this text, because the file delete phrases the same refusal in other words. Use the code in `error.details.error_code` to recognize it.